Inside a gardening advice app sits a small sizing helper with an old model ID hard-coded, written on the assumption that text has one size everywhere. The app itself now answers with Claude Fable 5.2, and the helper's numbers run low.

The Claude token counting endpoint counts under the tokenizer of whichever `model` is passed; a tokenizer is what splits text into tokens. Claude Fable 5.2 uses the tokenizer introduced with Claude Opus 4.7, which yields roughly 30 percent more tokens than models before Claude Opus 4.7, depending on content. The helper should pass the ID of the model that will really be used. In the Python SDK:

```python
import anthropic

client = anthropic.Anthropic()

response = client.messages.count_tokens(
    model="claude-fable-5-2",
    messages=[{"role": "user", "content": "When should I prune my roses?"}],
)

print(response.json())
```

The `input_tokens` value that comes back is an estimate.